Coaches at a rowing club federation attach training plans, voice memos, links, and race photos when they ask Claude for advice. A developer needs to know what the screening server will see for each upload.

With Inference hooks (Claude Enterprise only), Anthropic sends the AI security server a prompt frame before inference starts. Uploads appear as `attachment` blocks with `file_name`, `media_type`, `size_bytes`, and `text`:

```json
{
  "type": "attachment",
  "file_name": "q2-report.txt",
  "media_type": "text/plain",
  "size_bytes": null,
  "text": "Q2 revenue grew 14% quarter over quarter..."
}
```

When available, `text` holds content such as extracted document text, an audio transcript, or link metadata. A prompt frame never holds raw attachment bytes. Unknown values are `null`: a race photo, being an image, arrives with both `file_name` and `text` set to `null`.